The operations lead for a help-desk product built on the Claude API is writing a runbook. Anthropic has said that the product's customers apply to it directly for zero data retention (ZDR). Her draft repeats every task for every new customer, and it looks far too long.

Claude Platform's process for these customers, called end customers, has six steps, and the vendor does the first two only once:

1. Separate traffic into a ZDR workspace and a 30-day retention workspace.
2. Accept the Platform Zero Data Retention terms.

The remaining four repeat for each end customer:

3. Create a user profile.
4. Send the enrollment link.
5. Check for Anthropic's approval.
6. Move the customer's traffic to the ZDR workspace.

She can split the runbook into a one-time setup page and a four-step checklist for each customer.